The Zoom Cobrowse SDK requires no installation by the customer. It is pure JavaScript delivered via CDN (content delivery network), and no plugins or extensions are needed. The get-started guide in the Zoom plugin (anthropics/knowledge-work-plugins) gives this answer to the question of whether the customer has to install anything before a cobrowse session with a support agent.